The owner of an online bike-parts shop plans an agent that will run many times a day. She asks which model it should use and whether the bill will grow with every run.

When building on Claude Managed Agents, Anthropic's launch-your-agent skill has Claude list the available models with `GET /v1/models`. Here `$BASE` is `https://api.anthropic.com/v1`, and `"${H[@]:0:4}"` sends the API key and version headers:

```bash
curl -sS "$BASE/models" "${H[@]:0:4}" | jq -r '.data[].id'
```

The skill's default is the newest Opus-class model. It tells Claude to reach for Sonnet-class when speed or run cost matters more for the use case, and names three examples: high-frequency runs, latency-sensitive paths, and a founder asking for cheaper or faster. Her frequent schedule and her concern about cost both point toward Sonnet-class.